**One wrapper library, four places to run**

An open-source maintainer publishes a small library that lets hobby projects start autonomous Claude jobs. A bug report arrives: the example that works for him acts differently for a user whose account is on Amazon Bedrock.

The library wraps Claude Managed Agents, which is in beta on four platforms: the Claude API, Amazon Bedrock, Claude Platform on AWS, and Claude Models on Google Cloud (Anthropic managed). On the three cloud platforms, some features and session behavior differ from the Claude API. He should therefore check each platform's documented differences before treating the report as a bug in his code.

The beta header is `managed-agents-2026-04-01`. The SDK and the `ant` CLI set it automatically, while raw HTTP requests send it explicitly, unless a particular feature's instructions call for another header:

```
anthropic-beta: managed-agents-2026-04-01
```